**`references/scverse_qc_guidelines.md`: contents**

`references/scverse_qc_guidelines.md`, the reference file of the single-cell-rna-qc skill in Anthropic's bio-research plugin (knowledge-work-plugins repository), covers six areas of quality control (QC) for single-cell RNA-seq data. It explains each QC metric and why it matters. It gives the rationale for thresholds based on MAD (median absolute deviation) and why they are better than fixed cutoffs. It offers guidelines for interpreting histograms, violin plots and scatter plots, sets out species-specific considerations for gene annotations, and says when and how to adjust filtering parameters. Its advanced topics include ambient RNA correction and doublet detection.